A property manager's developer pipes tenant maintenance requests through the Claude API. Some arrive as scrambled text, and for those the app pays for several paragraphs describing why no work order can be written. The app throws all of that text away.

The stop-sequence sentinel pattern removes the waste. A sentinel is a distinctive marker string, and a stop sequence is a string that halts generation when it appears in the output. The pattern has two parts that must use the same string. First, the developer instructs Claude to emit a sentinel such as `<CANNOT_REVIEW>` the moment it detects that it can't proceed. Second, she registers that string with `stop_sequences=["<CANNOT_REVIEW>"]` on the request. When the sentinel appears, generation ends there, so no tokens go to explaining the failure, and the response comes back with a `stop_reason` of `stop_sequence`.